Eight to twelve pages is the required length of an earnings update, so a report of 6 or 15 pages fails the check; the 8-12 charts must likewise all be embedded and carry numbers and captions. Citations and links are sampled rather than checked in full at this stage: 3-4 figures or tables are inspected for sources with clickable hyperlinks, and 3-4 links are tried with Ctrl+Click. The earnings-analysis skill in Anthropic's anthropics/financial-services repository includes these steps in its 5-Minute Final Review.